**Merge gate for preserved-thinking changes**

Use this gate for any change meant to stop a Claude API harness from invalidating thinking blocks on a model with preserved thinking (Claude Fable 5.2 or 5.1, Claude Mythos 5.2 or 5.1, Opus 5.5+, Sonnet 5.5+, Claude Haiku 5.5). On these models a `thinking` block's `signature` records the system prompt, tools and messages that preceded it, so rewriting any of them breaks the block. The *slice* is the set of conversations replayed for measurement, and the *first-break pair* is the pair of requests at which a conversation first breaks.

**Gate 1: the pair diff.** Run `prefix_diff.py` on the first-break pair. The line describing the edit you targeted must be gone. This gate judges one fix and nothing more.

**Gate 2: is the pair fully clean?** If other lines remain, stop here and repair those. The replay probe, which measures the end-to-end outcome, has something to report only after every line on the pair has been cleared.

**Gate 3: the probe.** Replay the same slice as before. Record two values beside the previously kept state: the share of conversations with a break, and the turn at which the first break occurs.

**Gate 4: the quality eval.** This gate is conditional. Run it when an eval exists and the change belongs to the kinds that affect behavior. Like the probe, it follows the pair diff and waits for a clean first-break pair.

**Sign-off.** Base the keep-or-revert call on the whole slice. One conversation that improved sharply, or one that got worse, justifies neither outcome.